**Why `CLAUDE.md` is empty after saving instructions**

A Claude Desktop on third-party (3P) user may find that the `CLAUDE.md` file which held their **Global instructions** text has become empty. The text isn't lost. It now lives in the box under **Settings > Your Claude** that displays that older text, and saving that box is what clears the file. The box, available where sessions run on the device, is called **Instructions for Claude**, and it's where users edit those instructions.